**Didn't save the resource IDs when we added files to a Claude Managed Agents session. Any way to get them back?**

Yes, listing the session's resources returns them. The endpoint is `GET /v1/sessions/{session_id}/resources`, part of the session resources API in Claude Managed Agents (beta, header `managed-agents-2026-04-01`). Using the Python SDK:

```python
listed = client.beta.sessions.resources.list(session.id)
for entry in listed.data:
    print(entry.id, entry.type)
```

Every entry in `.data` carries an `id` and a `type`, and the call covers all resources on the session. From a terminal, the CLI equivalent is `ant beta:sessions:resources list`. The IDs you recover this way are the ones to pass when deleting a resource from the session.